Claude's voice mode on a phone needs a recent version of the mobile app. Claude for iOS requires iOS 18 or later, and Claude for Android requires Android 8.0 or later. If voice mode asks for a newer app, update it and try again; the error may look different in CarPlay or on a very old version. Where an organization manages the app, ask its IT team to update it.